Someone who needs headcount or turnover figures before a meeting, faces a pile of time off requests, wants a candidate's status without opening the ATS (applicant tracking system), or has a people question come up midway through other work is the kind of user this connection has in mind. Those four cases are the examples given by the BambooHR listing in the Claude marketplace for why one would connect BambooHR to Claude.